Priya runs a small invoicing app and wants its chat assistant to answer questions such as "what is 1,984,135 times 9,343,116?" with numbers that her own code has computed. So far she has been copying each question into a spreadsheet to check the reply.

What fits is a custom tool on the Claude API: a function that her application owns and that Claude can ask to have run. The Claude Cookbook recipe "Using a calculator tool with Claude", published on April 3, 2024, demonstrates this in Python. She defines a calculator tool that accepts a mathematical expression. Claude reads the user's question and requests the tool with an expression, her code evaluates that expression, and the result goes back to Claude, which then writes the answer for the user.